**Q: For manual auth on an MCP tunnel, I just copy the token from the Console and I'm done, right?**

The token is half of it. Manual authentication for an MCP tunnel on Claude Platform (research preview) means you provide two static credentials yourself: the tunnel token from the Claude Console, and a server certificate signed by a certificate authority (CA) that you register in the Console. Anthropic won't connect to the tunnel until a CA certificate is registered. Manual setup is the alternative to programmatic access, the recommended option, where Workload Identity Federation lets the stack fetch the token and register a CA certificate automatically.